**Membership first, then the deploy setting**

Because the Tunnels API checks the workspace memberships of a federation rule's service account, a programmatic-access MCP tunnel (research preview on Claude Platform) in a non-default workspace needs that account added to the workspace. The deployment must be told the workspace ID as well. Helm users pass it through `api.wif.workspaceId`, and Docker Compose users pass it through `ANTHROPIC_WORKSPACE_ID`.